**`Credentials rejected` and `Authentication failed` on Auto mode turns**

Both messages can appear in the Code tab of Claude Desktop on third-party (3P) when an LLM gateway, or the provider behind it, answers requests for the provider's Auto mode review with a `401`. `Credentials rejected` goes with a static API key and shows right away. `Authentication failed` goes with sign-in through an identity provider, and the session can retry for a few minutes before showing it. Neither message names Auto mode.